**What's the right recovery logic for the Claude API's "bound to a different conversation" 400? Our generic retry loop just fails again.**

An identical retry can't succeed, since the history still holds whatever changed ahead of the thinking block. Use this pattern:

1. On every request, send the beta header `thinking-binding-controls-2026-08-01` and set `thinking.block_binding.prefix_mismatch_behavior` to `"error"`. A prefix check failure is then a 400 on every model.
2. When the error arrives, move only that conversation to `"drop_block"` for all of its later requests.
3. Save that choice with the conversation, because the API doesn't remember the setting between requests.
4. Resend one time, and log the error.

Getting the same error on the retry means the setting never reached the API. Check whether a proxy or library removed the header.